**We signed ZDR terms with Anthropic a while back. Surely those cover our customers' traffic too?**

That isn't safe to assume. If your company accepted zero data retention (ZDR) terms earlier, ask your Anthropic account team whether you need to accept new ones. After that, look in the Verification Portal under **Platform Zero Data Retention terms** for terms covering the Claude traffic of your customers ("end customers").

Amazon Bedrock has a more definite rule: when you have already accepted the version of the terms that the Verification Portal shows, there's no need to accept them a second time. The version is what matters there, so an older acceptance counts under this rule only if it matches what the portal displays.